A model switch to or from Claude Fable 5.2 or Claude Mythos 5.2 doesn't always carry the conversation's reasoning along. Some switches drop it and return no error, and a switch back to Claude Fable 5.1 is one example. Before moving a conversation onto or off either model, check which switches keep the reasoning, a topic known as preserved thinking across models.